`/ultrareview`, a review command in Claude Code, uploads files, and key files are kept out of those uploads. Version 2.1.280 extended that exclusion to renamed copies of key files. Names such as `id_rsa copy` or `kubeconfig (1).yaml` now also stay on the user's machine and are not sent with the upload.